An intern and a director ask Claude the same question about pipeline numbers in the sales Slack channel. The intern has no login for the data tool and is surprised to get an answer at all.

This is how Claude Tag (Claude working in Slack channels, on Team and Enterprise plans) is designed. It uses its own accounts through the connections that reach the channel, and those connections give everyone in the channel the same capability. The shared work doesn't change based on who asked, so whoever connects a tool should size its access for the whole channel.

Personal access is a separate addition. A member's own connectors can additionally serve that member's own task, with their approval. If the director approves using hers for her request, that work runs with her permissions and under her name.